Expecting a simple form, a developer working on a birdwatching journal app clicks **Create key** on the Claude Console's API keys page. The dialog that opens offers other ways to connect, and he sees no field for a name. He only wants the plain secret for his code.

To get a Developer API key, the secret that lets code call Claude, he clicks **Somewhere else** when the dialog first offers those alternatives. He then names the key and chooses three settings:

- **Expires** sets how long the key lasts, and it can't be changed later.
- **Linked account** sets who the key acts as.
- **Scope** sets the workspace the key works in.

When the dialog doesn't show other connection options first, he goes straight to the name and settings.